A pitch deck that matches the seller's brand and also speaks to one prospect's priorities needs two inputs. The first is a brand taxonomy covering visual identity, such as fonts and color palettes. The second is context drawn from CRM data, transcripts of past calls and earlier interactions. In Mutiny's sales-asset platform both meet in the context of the Creative Agent, which sends out the Research Agent to gather the second input when a rep requests the deck.